**Stopping Claude's commands from altering shared temporary files**

The user's temporary folder on macOS holds files used by Claude Desktop on 3P and by macOS's developer tools, which work outside a corporate launcher's sandbox. A launcher's sandbox has to allow writes to `$TMPDIR` for Claude Code, so those files need separate protection from Claude's commands. An administrator provides it with one extra line in the launcher's `sandbox-exec` profile, added below the write-allowing rules:

```text
(deny file-write* (regex #"^/private/var/folders/[^/]+/[^/]+/T/(\.?com\.anthropic\.|android-setup\.|ccd-|claude-|dxt-|hlsp-|mcpb-|xcrun_db)"))
```